**Q: A handful of résumés keep failing Claude's schema check even though my prompt and schema line up. I was planning to skip them silently. Objections?**

Yes: log those requests or route them to a person rather than dropping them. When `schema_enforcement_failed` repeats and the prompt and schema ask for the same keys and values, further resends might not help. This stop reason, which structured outputs can return on models later than Claude 5.5, marks a response that doesn't match the schema, and the input itself may be the cause. One possibility is a missing value, such as a résumé with no graduation year when the schema requires one. Another is a case that the schema can't express at all. A log entry or a human reviewer keeps those records from disappearing.